Two analysts at a genomics core facility each need to merge single-cell datasets. One has no cell type annotations at all and just wants a first look. The other has annotations for only some of her cells and fears that an incomplete set is useless.

The scRNA-seq integration reference `scrna_integration.md`, part of the scvi-tools skill in Anthropic's bio-research plugin, points them to different models. The first analyst should use scVI, the unsupervised model. It needs no labels and is meant for exploratory analysis or for data with no labels available.

The second analyst should use scANVI. This semi-supervised model extends scVI with cell type labels for better biological preservation. It does require labels, but according to the reference partial labels are OK, so her incomplete annotations qualify just as a full set would.